Answering a support ticket usually means locating it, reading what has already been said, and writing a response. One Claude marketplace plugin covers those steps: it searches out tickets, goes through their history and prepares a draft reply, which is then left for a support agent to approve. That plugin is Zapier for Customer Support, which operates in Zendesk, Freshdesk, Help Scout, Intercom and Front.